A legal operations manager is writing a one-page guide for colleagues about the add-ons their team uses with Claude. For each one he records what actions it makes available, by exact name, so that people recognize them.

His entry for Legora, a plugin on the Claude marketplace that brings Legora's legal intelligence into Claude, is short. Under its Tools heading, the Legora listing shows a single tool:

```
ask_legora
```

No other tool appears there. The name corresponds to what the listing says the plugin lets Claude do: ask Legora a question and receive a grounded text answer with links back to Legora for citations, source review, and auditability. The manager writes down `ask_legora`, in lowercase with an underscore, as the one tool listed for the Legora plugin.